Walter, a retired machinist who uses Claude to plan woodworking projects, has gotten as far as the editing view for the screen his iPhone shows before he unlocks it. He keeps tapping around the clock near the top and cannot work out where the Claude shortcut belongs.

He needs to look lower. On the iOS Lock Screen, the shortcut for Claude for iOS goes in one of the two circular slots at the bottom, and either slot will do. After tapping and holding the Lock Screen, tapping "Customize" and choosing "Lock Screen," Walter clicks an empty area on the left or right bottom slot. He then scrolls to add the item called "Open Claude" and clicks "Done" in the top right corner. This Lock Screen feature is available on iOS 18 and above.